Later steps reuse values from earlier ones when you prepare Azure Kubernetes Service (AKS) pods to call the Claude API with Microsoft Entra tokens. Start with the cluster: enable its OIDC issuer and workload identity, and keep the issuer URL. Next comes a user-assigned managed identity, whose Client ID goes into the annotation of the Kubernetes service account created third. Fourth, a federated credential on the identity trusts the saved issuer for that account. The pod then gets its label and service account, and finally you decode a sample Entra token. That sequence configures Entra Workload Identity.